`id()` is the accessor for an environment's identifier in the Anthropic Java SDK. It is called on the object returned by `client.beta().environments().create(...)`, the method that creates a Claude Managed Agents (beta) environment. The identifier has the form `env_...`, and it is separate from the label given to `.name(...)`, such as `"my-dev-env"`.

```java
System.out.println("Environment ID: " + environment.id()); // env_...
```